**`ANTHROPIC_BEDROCK_REGION_PREFIX` and `modelOverrides`**

`ANTHROPIC_BEDROCK_REGION_PREFIX`, set to `global`, moves all models in Claude Code to Amazon Bedrock's global profiles.

```
ANTHROPIC_BEDROCK_REGION_PREFIX=global
```

It was named in version 2.1.354 (December 21, 2026), which kept Bedrock on an older Opus and Sonnet in the EU, Japan and Australia while they have no 5.6 profile. `modelOverrides` serves the opposite goal. A full model ID such as `claude-opus-5-6` can go to the `global.` profile if your region has none, and mapping that ID to a regional profile in `modelOverrides` keeps you in your region.